**Q: I noticed something called Legal Data Hunter among the Claude plugins. What does it actually give Claude, and how much material is in it?**

Legal Data Hunter is a plugin listed in the Claude marketplace that connects Claude to a database of legal documents. According to its listing, the collection holds 23M+ documents from 160+ jurisdictions, and Claude reaches all of it through one MCP server, the connection through which the plugin's tools are made available to Claude. The listing's one-line summary reads "Search 23M+ legal docs in 160+ jurisdictions." Both figures are Legal Data Hunter's own, and both carry a plus sign, so the company presents them as lower bounds rather than exact counts.